The cold-start-interview skill in Anthropic's `regulatory-legal` plugin (`claude-for-legal` repository) tells Claude to verify legal facts that users state during setup. It covers rule citations, statute numbers, case names, deadlines, thresholds, jurisdictions and registration numbers, when they are something Claude can sanity-check, and the check comes before anything is written into the configuration. If a statement conflicts with Claude's understanding or with something the user pasted, Claude is to raise it: "You said the threshold is X; my understanding is Y — can you confirm which goes in the profile? `[premise flagged — verify]`"